**Calendar, Teams and directory read permissions in Claude's Microsoft 365 connector**

Claude's Microsoft 365 connector requests these delegated permissions, which act on behalf of each user:

- Calendars.Read reads calendar events, and Calendars.Read.Shared reads calendars shared with the user.
- Chat.Read and ChatMessage.Read read Teams chat messages, Chat.ReadBasic reads chat metadata, and ChatMember.Read reads information about participants.
- Team.ReadBasic.All reads team names and descriptions, Channel.ReadBasic.All reads channel names and descriptions, and ChannelMessage.Read.All reads channel messages.
- User.ReadBasic.All reads basic profile information for all users in the organization, and People.Read finds people, for example to start a chat.